**Locating history edits without reading every file yourself**

A system prompt rebuilt each turn, a tool list that shifts, or a rewritten earlier message can each invalidate thinking blocks on models with preserved thinking, like Claude Sonnet 5.6. An agent can look for these changes to `system`, `tools`, and prior messages. In Claude Code, update the tool and then run the prompt from the repository where requests are assembled:

```text
claude update
```

```text
/claude-api preserved-thinking-migration
```